**Limiting wait time per client or per call in Python**

One timeout that serves as the default for a whole client became configurable in Anthropic's Python library on 2023-08-16, in release 0.3.10. Handing a timeout object from the httpx library to a single method came later, on 2023-11-08. That second feature, which let a method's timeout argument take an `httpx.Timeout`, belonged to release 0.6.0 of the Anthropic Python SDK.